**Writing a setup script for our TypeScript Claude bot. Which npm lines prepare it for tracing?**

*The bot has never had telemetry, and I'd like to see spans printed first.*

Two lines do it. The first installs the Anthropic TypeScript SDK, or upgrades it to the latest version:

```bash
npm install @anthropic-ai/sdk@latest
```

The second applies because your application has no OpenTelemetry SDK yet. It installs four packages, giving you the OpenTelemetry SDK with a console exporter, which prints spans (one record per traced request or tool use):

```bash
npm install @opentelemetry/api @opentelemetry/sdk-trace @opentelemetry/context-async-hooks @opentelemetry/core
```

If you reuse the script for a TypeScript application that already uses the OpenTelemetry SDK, leave the second line out.